Holiday traffic forecasts for a gift-recommendation widget show peaks near 7,000 Claude API calls per minute. The retailer is on the Build tier and currently uses Claude Sonnet 4.6.

That peak does not fit. On Build, Claude Sonnet 4.6, Sonnet 5, Opus 5, Opus 4.x (Opus 4.8, 4.7, 4.6, and 4.5 together), and Haiku 4.5 each allow 5,000 requests per minute (RPM), 5,000,000 input tokens per minute (ITPM), and 1,000,000 output tokens per minute (OTPM). Claude Opus 5.6/5.5, Sonnet 5.6/5.5, and Haiku 5.5 have the same token limits with 10,000 RPM, which covers the forecast.

Claude Fable 5.2 and the Fable 5.1/Fable 5 group also each offer 10,000 RPM, but with 1,500,000 ITPM and 300,000 OTPM. Whichever model the team picks, it should move heavy traffic gradually, since each model has its own cap on how fast usage can grow.